`BetaManagedAgentsSessionResource` is a type in the Claude API beta that represents a session resource. It is a union, meaning that a value of this type is one of several alternative types. The three alternatives are `BetaManagedAgentsGitHubRepositoryResource` for a GitHub repository, `BetaManagedAgentsFileResource` for a file and `BetaManagedAgentsMemoryStoreResource` for a memory store. The API reference defines it as follows:

```
BetaManagedAgentsSessionResource = BetaManagedAgentsGitHubRepositoryResource or BetaManagedAgentsFileResource or BetaManagedAgentsMemoryStoreResource
```